Lattice MCP, the connection between Lattice and Claude offered through the Lattice plugin, serves two groups according to its Claude marketplace listing. Employees can submit updates. Managers can draft stronger reviews and prepare for people conversations. The listing says this work can be done without leaving the conversation in Claude.